Turning off dynamic filtering on a newer web search version means telling the Claude API that Claude should run searches itself rather than from code execution. From `web_search_20260209` onward, searches are called from code execution by default, so the direct route must be requested, and models without programmatic tool calling support need it to avoid a 400 error. The field for this is `allowed_callers`, accepted by every version of the tool: `["direct"]` for direct calls, `["code_execution_20260120"]` for calls from code execution.

```json
{"type": "web_search_20260209", "name": "web_search", "allowed_callers": ["direct"]}
```